**An edited command or agent in an added directory isn't picked up**

You change a file in `../cli/.claude/commands/` or `../cli/.claude/agents/` during a Claude Code session, and the session doesn't reflect the edit. The fix is a restart, because Claude Code doesn't watch those two folders in a directory added from outside the project. Skills are treated differently: the same directory's `.claude/skills/` folder is watched when the directory was passed at launch. The launch flag behind this behavior is `--add-dir`, as in `--add-dir ../cli`.